**Q: In Zoom Windows Meeting SDK Custom UI mode, I believe `onLayoutNotification` is where I reposition my video tiles after a resize. Do I have that right, and where do mouse clicks and key presses show up?**

You have it right. In `ICustomizedVideoContainerEvent`, `onLayoutNotification(RECT wnd_client_rect)` signals that the video container was resized. The Windows Meeting SDK guide in the partner-built Zoom plugin for Claude names it as the place to recompute element positions and lay the video elements out again.

Input arrives through another method of the same interface, `onWindowMsgNotification(UINT uMsg, WPARAM wParam, LPARAM lParam)`. It forwards mouse and keyboard window messages from the SDK's child HWND, an HWND being a Windows window handle. Both methods are among the 6 that the interface requires in SDK v6.7.2.26830.